To keep recent turns usable after trimming older ones yourself, you have to give up the thinking inside them. On Claude models with preserved thinking, `claude-sonnet-5-6` among them, that thinking followed messages you cut or summarized, so it fails the Claude API's prefix check for changed history. The turn itself is not lost, since Claude goes on reading it with the thinking absent. You can strip the thinking in your own code, or you can send `"drop_block"`, an option that needs the `thinking-binding-controls-2026-08-01` beta.